After a long back-and-forth in Claude Code, a product engineer finally has a plan for her notification feature. She had asked Claude to interview her about the undecided parts and write the result to `SPEC.md`, and the file now exists. Her instinct is to type "now build it" in the same conversation, which is full of discarded ideas and half-answers.

The better move is to start a fresh Claude Code session and build from `SPEC.md` there. The build then begins with a clean context and with a written definition of done.

She should keep the file once the build is finished, because it has a second job. When she later sets up a review of the work, `SPEC.md` is the file she points the reviewer at.